An accountant types a one-time code whenever she signs in to her firm's reporting server. One morning Claude Desktop can't complete that sign-in for her remote session, and it also can't reconnect by itself with her saved password.

These symptoms point to Claude Desktop's SSH sign-in helper, a program that displays the OpenSSH client's prompts. Without it, any sign-in that needs a password, a one-time code, or a key passphrase fails, and the app can't reconnect on its own using a saved password.

The error card's title tells her IT contact which kind of failure occurred. "This computer won't start Claude's SSH sign-in helper" means the operating system blocked the program. "Claude's SSH sign-in helper isn't working on this computer" means the program is missing or doesn't work, and **View details** gives the cause on its `What failed:` line.